# Briefing: what `modernize-verify` checks for an uplift

An uplift, in the code-modernization plugin for Claude Code, moves code within the same stack. The `modernize-verify` command applies extra checks to it, built around `BASELINE.md`, the file that records the old version's test numbers. `$system` below is the system's name.

**The re-run.** For the units the baseline covers, Claude is told to delete build output and runner caches (for example `target/`, `obj/` or `.pytest_cache/`) and run the full suite with the command `BASELINE.md` records, adding `-Dmaven.test.failure.ignore=true` on Maven.

**The comparison.** The new results are then set against the baseline:

```
python3 "${CLAUDE_PLUGIN_ROOT}/scripts/baseline_diff.py" analysis/$system/BASELINE.md --junit <results folder>
```

A test that pins the old version's behavior and fails on the new version is a difference rather than a test bug. Each one goes to a person, who fixes the code, updates the test, or approves it in a `BASELINE.md` table headed "Approved differences" with the columns `| Test | Reason |`. Claude neither edits nor approves.

**A measured baseline.** The numbers in `BASELINE.md` count only with backing: a per-test result file (JUnit or `.trx` XML), a per-test JSON map such as `{"<test id>": "PASS"}`, or a raw runner log with a summary line. The backing sits in `analysis/$system/baseline/` or is named on a line beginning `Recorded:` or `Machine-readable:`. A hand-typed table or a file of bare counts reaches only PARTLY PROVEN.

**Tests kept.** Test files in the legacy code and the working copy are compared. A removed file, or more than a quarter changed, becomes a gap for human review. The check sees that files changed but cannot spot weakened assertions.

**Deltas covered.** Every Behavioral-silent delta in `DELTA_CATALOG.md` needs a working-copy test naming its site's file. Uncovered deltas are listed, with advice to add a characterization test there.